An alert fires at a sports-statistics company whenever less than 90% of its agent's prompt tokens come from the prompt cache. It began firing the day the developer started cutting down bulky search results during long sessions.

A drop like that appeared in Anthropic's long triage runs on Claude Sonnet 5 on August 19, 2026. With no context lifecycle lever, 95% of prompt tokens were read from the cache. With the prune, which rewrites oversized search results, the share was 85%. Context editing also gave 85%. Within the prune runs, cache reads made up 89% on the first request after a task boundary and 81% on other requests.

The share alone does not show whether a lever pays. At the same 85%, the prune cost 39% less than the baseline and context editing cost 4% more. The developer should check cost per run too.